# Code review: a launch script that loads Claude Code plugins

A teammate submitted this script for starting Claude Code with two plugins under development:

```bash
export CLAUDE_CODE_PLUGIN_DIRS=./my-first-plugin
claude plugin validate ./my-first-plugin
claude --plugin-dir ./other-plugin.zip
```

The pull request also proposes moving the variable into the project's settings later.

**Use an absolute path.** `CLAUDE_CODE_PLUGIN_DIRS` is the environment variable for loading plugins in a session where the `--plugin-dir` flag can't be added, and it takes absolute paths. Replace `./my-first-plugin`.

**Combining the variable and the flag is fine.** Claude Code loads a path from the variable exactly as it loads a `--plugin-dir` path, for that session. The two sources add up, so both plugins load and neither replaces the other.

**Drop the settings plan.** Project and local settings can't set this variable, so it has to stay out of them.

**State the requirements.** The variable needs Claude Code v2.1.280 or later. Managed settings can also turn off `CLAUDE_CODE_PLUGIN_DIRS` and `--plugin-dir`, which is worth a comment for anyone whose plugins don't load.

**Tighten the validation step.** `claude plugin validate` inspects the manifest (`plugin.json`) and the frontmatter in all skill, agent and command files, and returns exit code `0` with `Validation passed`. Adding `--strict` makes warnings fail too. The script also ignores the exit code, so chain the commands.

Suggested version:

```bash
# Requires Claude Code v2.1.280+; managed settings can disable both load routes
export CLAUDE_CODE_PLUGIN_DIRS=/home/sam/projects/my-first-plugin
claude plugin validate /home/sam/projects/my-first-plugin --strict \
  && claude --plugin-dir ./other-plugin.zip
```